When the judge in `/math-proof:siege` (math-proof plugin) plans round r, its knowledge of the run comes from files in the run directory `DIR`. The statement to work on sits in `problem.md` and the judge's own notes in `notes.md`. Last round's summary is `summary.md`, which round 1 lacks, and recorded claims are in `ledger.md`, missing or empty until a first entry. Worker results are the `round{r-1}_q*.answer.md` files that `index.md` marks "answered", along with `extra_q*.answer.md` files if there are any. This file list opens the skill's plan brief.